Before the Model Context Protocol (MCP) tasks proposal settled on a general task primitive, its authors had drafted asynchronous execution for tool calls alone. That draft labeled each tool as synchronous, asynchronous or both, gave tool call requests and responses their own new fields, and had servers declare a capability for async tool execution. The label was an `invocationMode` field on tool definitions, and the draft was proposal #1391. SEP-1686, created 2025-10-20 and now a historical record, lists it among the alternatives that were rejected.